**Measuring prompts without being able to run them**

How long are the recipe prompts getting? A meal-kit company wants a planning tool that answers this by measuring each prompt's size and showing which Claude models are available. The tool should never generate a reply.

That split is possible on Claude Platform on AWS because counting and generating are separate IAM actions in the `aws-external-anthropic` namespace:

| Route | IAM action |
| --- | --- |
| `POST /v1/messages` | `CreateInference` |
| `POST /v1/messages/count_tokens` | `CountTokens` |
| `GET /v1/models` | `ListModels` |
| `GET /v1/models/{id}` | `GetModel` |

The planning tool's policy allows `CountTokens` for measuring, `ListModels` for the overview of models and `GetModel` for looking up a single one, and it omits `CreateInference`. The reverse also applies to the production recipe service: if it both generates and counts tokens, it needs `CreateInference` and `CountTokens`, since each route has its own action.